Network settings in Claude Cowork are applied when a new session is created. Changing the network access mode or adding domains to the allowlist during an active conversation has no effect on that session. Starting a new conversation brings the updated settings into force. On Team and Enterprise plans where Chat and Cowork are separate options, these settings are in **Organization settings > Capabilities** under **Code execution**.